**`agents.versions.list`**

`client.beta.agents.versions.list` lists the versions of an agent in Claude Managed Agents (beta). The path is the same in the Python and TypeScript SDKs, and the Go SDK names it `client.Beta.Agents.Versions.List`. The agent versions resource has this single method and nothing else: it offers no call to create, retrieve, update, delete or archive a version.

```python
client.beta.agents.versions.list  # Python and TypeScript
```

```go
client.Beta.Agents.Versions.List // Go
```